**The "Shopper Preferences" memory store and its mount path**

"Shopper Preferences" is the name of the memory store in the Claude Cookbook shopping-assistant example published April 24, 2026. A memory store, part of the Claude Managed Agents public beta, is a named container for text files. Once attached to a session, this store was mounted at `/mnt/memory/shopper-preferences` in the agent's environment. It was created with the Anthropic Python SDK:

```python
store = client.beta.memory_stores.create(
    name="Shopper Preferences",
    description=(
        "Personal shopping preferences for a single customer: "
        "sizes, style, budget, favorite brands, and materials to avoid."
    ),
)
```